`edit-reusable-email-template` is the revision skill in Email Template Design – Automations.app, a Claude marketplace plugin for HTML email templates. It works on an existing HTML email template or on an owned mockup. The plugin's listing says that the skill preserves four things while it revises: approved copy, links, brand and reusable blocks.